**Q: What shows up on the pull request, step by step, when Claude Code Action reviews it with progress tracking on?**

The Claude Code Action solutions guide describes four steps as the expected output of a review run with `track_progress: true`:

1. Claude creates a tracking comment that reads "Claude Code is reviewing this pull request..."
2. It updates that comment with progress checkboxes as it works.
3. It posts detailed review feedback with inline annotations.
4. It updates the tracking comment to "Completed" when done.

The tracking comment is thus created at the start, edited during the work, and marked finished at the end. For the basic example without tracking, the guide's expected output is just review comments posted directly to the pull request, with inline annotations where appropriate.